**Recovering from a failed MCP tunnel setup run**

When certificate setup with a setup token fails on a Docker Compose install of a Claude Enterprise MCP tunnel, leave the `data/` directory in place. Fix the setup error, export the token as `API_TOKEN` again, and rerun the setup component from the deployment directory:

```bash
docker compose run --rm -T -e API_TOKEN setup </dev/null
```

To tell whether the new attempt worked, read the end of the log. A run that passed closes with the message `init completed successfully`.